**Vault keys and what the agent can do with them**

The API key held in a Claude Managed Agents (beta) vault credential sets the range of actions open to the agent, because the agent can do anything that key allows. A vault is the store that holds secrets for sessions. Scope each key minimally before saving it there. When a key's permissions are broader than the task needs, the blast radius grows: if the agent behaves unexpectedly, it has more that it can affect. A Notion key stored as `NOTION_API_KEY`, for example, should carry only the permissions that the job calls for.